A tabletop-game companion generated a campaign map in the background last Saturday. A week later, the group reopens the saved conversation to ask rules questions, and the resume code loads a slimmer tool list because no job is active.

The slimmer list has to keep one entry. The saved history used async tools on the Claude Messages API: it holds a running result (a `tool_result` block with `status: "running"`) and a late result (the later block for the same call that delivered the map). Any request whose `messages` contain either kind must have an entry for the wait tool, even after every async call has ended:

```json
{ "type": "wait_20261101", "name": "wait" }
```

What counts is the content of the conversation, not whether work is in progress. The resumed session also needs Claude Opus 4.8 or a newer model, since older models reject such requests with a 400 error.